**Got an `org:admin` token. Where does it go?**

Q: First time on the Admin API. I have an access token for setting up Enterprise Frontier Safeguards customer-owned storage and I'm using cURL. Which header carries it?

A: It goes in the `authorization` header as a bearer token. Keep the token in the `ANTHROPIC_AUTH_TOKEN` environment variable and let the shell expand it in your cURL options:

```bash
-H "authorization: Bearer $ANTHROPIC_AUTH_TOKEN" \
-H "anthropic-version: 2026-10-21" \
-H "anthropic-beta: efs-2026-10-01"
```

The last two lines are the other headers that every cURL request in this setup sends, including the beta header for Enterprise Frontier Safeguards (EFS), which is in beta. The token needs the `org:admin` scope, and its account needs the admin role. It's also short-lived, so replace it with a new one when a request returns a 401 error.